# Maintainer's notes: adding Claude Sonnet 5.6 to a multi-platform wrapper library

A wrapper that builds Claude requests differently for each model ID has to learn the new ID. Until it does, it might send settings that Claude Sonnet 5.6 rejects, which is why users of such frameworks and gateways should install a release that recognizes the model.

**The mapping.** Five targets share one string, and Amazon Bedrock is the exception.

```python
SONNET_5_6_IDS = {
    "claude_api": "claude-sonnet-5-6",
    "claude_platform_on_aws": "claude-sonnet-5-6",
    "google_cloud_anthropic_managed": "claude-sonnet-5-6",
    "google_cloud_google_managed": "claude-sonnet-5-6",
    "microsoft_foundry": "claude-sonnet-5-6",
    "bedrock_runtime": "global.anthropic.claude-sonnet-5-6",
}
```

The keys in this Python dictionary are the library's own labels. The values are the real IDs.

**AWS needs two entries.** `InvokeModel` and `Converse`, the APIs on Amazon Bedrock's `bedrock-runtime` endpoint, take the prefixed form, and its `global` part permits AWS to route requests worldwide. Claude Platform on AWS takes the short form.

**Google Cloud needs no branching on the ID.** Claude Models on Google Cloud comes in an Anthropic managed and a Google managed version, and both use the string that the Claude API uses.

**Microsoft Foundry needs a README paragraph.** Users deploy the model with **Custom settings** and select a hosting option, which decides where their prompts are processed. Warn them that **Hosted on Azure**, the default, doesn't support some features and is unavailable to some Azure subscriptions.

**Dependency version.** If the library references an SDK constant for the model in place of a literal string, move the dependency to the latest version of the SDK, which provides that constant.